# Code review: `query()` options in a TypeScript Agent SDK service

The pull request under review builds this options object for `query()`. The variables `styleName` and `localPlugins` are defined elsewhere in the file.

```typescript
const options = {
  maxThinkingTokens: 8000,
  outputStyle: styleName,
  pathToClaudeCodeExecutable: "/usr/local/bin/claude",
  plugins: localPlugins,
};
```

**`maxThinkingTokens`: change requested.** This option, which limits the tokens for the thinking process, is deprecated. Move to the `thinking` option.

**`outputStyle`: change requested.** `Options` has no field with this name. An output style is activated through settings, either in a settings file or in the inline `settings` object:

```typescript
const options = { settings: { outputStyle: styleName } };
```

**`pathToClaudeCodeExecutable`: please justify or remove.** By default the SDK resolves the path from the native Claude Code binary that it bundles as an optional dependency. An explicit path is needed when the install skipped optional dependencies or the platform is outside the supported set. A single-file executable built with `bun build --compile` also needs it, because the bundled binary can't be resolved there at runtime. If this service fits none of those cases, delete the line.

**`plugins`: approved.** The option loads custom plugins from local paths. It expects an array of `SdkPluginConfig` and defaults to `[]`, so confirm that `localPlugins` has that type.

**Missing `maxTurns`: suggestion.** Nothing in this object bounds the number of agentic turns, and the option defaults to `undefined`. Setting it to a number, such as `maxTurns: 20`, fixes the maximum for each call.